**What `cma-egress` will and won't rewrite**

`cma-egress` is the egress gateway of self-hosted Claude Managed Agents, a proxy between sandboxes and the internet that is off by default. For an environment variable credential, where the sandbox holds only a placeholder for the secret, `cma-egress` puts the real value into outgoing requests. It does so in request headers alone and never touches a URL or a request body. With default settings, the one header it swaps is `Authorization`.